**Are Claude Code cloud scheduled tasks timer-only? I'd rather kick one off when something happens on GitHub, or call it from our own tooling.**

A timer is only one way to start them. A cloud scheduled task, which you create with `/schedule` in the Claude Code CLI using a claude.ai login (an API key doesn't work for this), can also be started by events. There are two routes:

* For a GitHub-event trigger, ask Claude to add one.
* For an API trigger, add it at claude.ai/code/routines.

Whichever trigger you choose, the usual warnings for these tasks still hold. Protect `main` with a GitHub branch rule the task can't bypass, and watch the first few runs before leaving it unattended.